A junior developer at a design agency wants colleagues to type a word in the team's chat and get matching stock photos back, with the bot remembering each person's settings. She has never connected a chatbot to an outside service and wants a working model to study.

The Team Chat samples reference in the Zoom plugin (part of Anthropic's knowledge-work-plugins repository) points to `unsplash-chatbot`, at github.com/zoom/unsplash-chatbot. It describes the sample as an image search bot that integrates the third-party Unsplash API with database storage. Its listed features are Unsplash API integration, database persistence with SQLite/PostgreSQL, image search and display, and user preference storage.

The reference recommends this sample for learning external API integration patterns, which is the skill she is missing. Its overview table lists the sample as Node.js and rates it Intermediate.